**The GitHub token is missing from the response**

Noor set up an agent to work on her studio's private game repository. Her test compares what she sent with what came back, and it fails because the GitHub token isn't in the response. She wonders whether it was dropped.

The omission is by design. In Claude Managed Agents (beta), `POST /v1/deployments` returns a deployment object whose `resources` array lists what is attached to its sessions, with types `github_repository`, `file` and `memory_store`. The array echoes the input minus write-only credentials. A repository's `authorization_token`, required for private repositories and optional for public ones, is write-only and never returned.

She sends:

```json
{
  "type": "github_repository",
  "url": "https://github.com/example/game",
  "authorization_token": "<token>"
}
```

The returned entry keeps `type` and `url` and has no token, so her comparison should skip that field. The token also can't be recovered from the deployment object later.